The choose-zoom-approach skill of the partner-built Zoom plugin for Claude names Zoom MCP (`zoom-mcp`) as the primary surface for AI-agent tool workflows over Zoom data. It also sets a limit on that recommendation through a guardrail: "Do not replace deterministic backend automation with MCP-only guidance." For deterministic backend automation, the same skill lists the Zoom REST API as the primary surface.